**Design note: connecting the Claude Agent SDK to a browser**

Two demos in Anthropic's `anthropics/claude-agent-sdk-demos` repository put a web interface in front of the Claude Agent SDK, and both use WebSocket, a two-way connection between a browser and a server. They are local development samples, not to be deployed to production or used at scale.

**Pattern A: the conversation itself.** The Simple Chat App is a chat UI built with React and Express and backed by the SDK. It shows a full conversation loop over WebSocket, with responses streamed to the user.

**Pattern B: Claude's questions to the user.** The AskUserQuestion Previews demo is a branding assistant. When Claude puts an AskUserQuestion question to the user, the options appear as visual HTML preview cards in place of plain text labels. Three pieces make up the design:

1. *An opt-in.* The demo sets the following value so that each option includes a styled HTML mockup:

```
previewFormat: "html"
```

2. *A round trip.* Questions travel from `canUseTool`, a callback in the SDK, out to the browser over WebSocket and back again.

3. *Plan mode.* The demo shows plan mode steering Claude toward asking clarifying questions before it acts.

**Which to study.** For a chat window with streaming replies, the Simple Chat App is the closer reference. For an interface in which the user picks among options that are easier to judge by sight than by label, AskUserQuestion Previews shows both the rendering and the path between the SDK and the browser.